**What do the client-side refusal-fallback samples in the Anthropic SDKs actually show?**

*Using Ruby. I want the fallback logic in my own process and don't know what to look for in the repo.*

Two things are demonstrated on the client side: how to register middleware, and how to work with fallback state. Those programs are under `examples/` in the Anthropic SDK repository for your language, which for Ruby is `https://github.com/anthropics/anthropic-sdk-ruby`. The same examples exist for Python, TypeScript, Java, Go, C# and PHP, while Rust is the only SDK language that lacks them. Alongside the client-side material, the refusal-fallback examples also cover the server-side option, the `fallbacks` parameter.